Tracking time in ClickUp from Claude involves a pair of tools. Creating a time entry corresponds to `createTimeEntry`, and fetching time entries corresponds to `getTimeEntries`. Both appear in the tool list of the ClickUp plugin in the Claude marketplace on claude.com, alongside eleven other tools for tasks, comments, spaces, lists and documents.